During a language practice session, a learner taps "harder vocabulary," and the app must give Claude a new instruction twenty turns in. The developer now rewrites the opening prompt each time. She also wants a one-off instruction for a single quiz turn.

Mid-conversation system messages fit the first need. On models that accept them, a developer can append a system message partway through a Claude API conversation. For the quiz, she should look at turn-scoped messages, a variant that has its own beta header.

Since support varies, she needs to confirm that her model accepts these messages. If the app uses prompt caching, the documented effect on the prompt cache is worth reading too. How to append the message, the accepting models and the header are at:

```
https://platform.claude.com/docs/en/build-with-claude/mid-conversation-system-messages.md
```